# Adding Values to a Project Tag Key with the Claude Admin API

A project tag key can keep a list of values, and the Claude Admin API extends that list through the Add Project Tag Value endpoint. The Admin API for project tags is in beta for eligible Claude Enterprise organizations, and each request must carry the header `anthropic-beta: ce-project-tags-2026-10-09`.

The endpoint is:

```
POST /v1/organizations/apps/project_tag_keys/{project_tag_key_id}/values
```

Its one path parameter, `project_tag_key_id`, is the ID of the tag key whose list should grow. These IDs begin with the prefix `tkey_`. The caller authenticates with an organization-level Admin API key that holds the `write:project_tags` scope.

The request body is small. It holds a single parameter, `value`, a string between 1 and 256 characters long. Within one tag key each value is unique, and matching is exact down to letter case. `Marketing` and `marketing` therefore count as two different values on the same key.

A successful call returns a `BetaProjectTagValue` object, which represents one of the key's listed values. It has five fields:

- `type` is always `project_tag_value`.
- `value` is the value's text.
- `project_tag_key_id` is the `tkey_` ID of the key that owns the value.
- `created_at` is an RFC 3339 datetime.
- `archived_at` is an RFC 3339 datetime for when the value was archived, or `null` while the value is active.

The meaning of `created_at` is wider than its name suggests. It records the moment the tag key first had this value, whether that happened because the value was added to the list or because it was set on a project. The timestamp is therefore not necessarily the time of the call that returned it.